Say Claude asked for a tool, your agent sent back the output, and that turn was refused. On a message thread that you manage by hand (beta, the Claude Messages API feature that stores a conversation briefly on the server), the usual advice after a refusal is to omit or reword whatever you just sent. Here omission isn't enough, because the earlier tool call is still unanswered in your history. The following turn has to include a `tool_result` for that pending `tool_use`.